**Q: I heard Claude for Outlook keeps chats in my browser only. If I clear the history, everything is gone, right?**

Not if you sign in with a Claude account and connect directly to Anthropic. In that setup, the Claude for Outlook add-in sends your conversations to Anthropic. What it sends includes the content Claude reads from your mailbox and calendar and any files you attach.

The history you see in the add-in is a local copy in your browser, and clearing chat history removes only that copy. The messages and attached files that Anthropic keeps are not deleted by it. On Anthropic's backend, inputs and outputs are deleted within 30 days of receipt or generation, except as described in Anthropic's privacy article "How long do you store my organization's data?"